**Q: I'm new to this. What are Claude's phone widgets meant for, and what does making one involve?**

Claude's Home Screen widgets, announced in beta on December 14, 2026, are personal widgets for things you want to check quickly on your phone. Anthropic's examples include notes for your next meeting and the tasks left before a launch. You make one through conversation. First, tell Claude what you want to see and how it should look; Claude can pull in details from an app you connect. If something needs changing, ask Claude to change it. When you are happy with the result, add the widget to your Home Screen alongside the apps you already use.